Low run-to-run variance is one criterion for choosing an eval or slice to hill-climb on for a Claude-powered app. It is judged from the baseline's per-rep scores, where a rep is one repeated run of the eval, and it should hold at small rep counts. If those scores swing widely, a "win" cannot be distinguished from variance. The response is to raise the number of reps or choose a calmer slice of the eval instead of chasing noise.